Context retention is important for continuity in conversations with a Claude support chatbot. As a characteristic of the HTTP service that wraps the chatbot code, it keeps the context intact when a user navigates away and then returns. It is one of three characteristics the service could have, the others being Server-Sent Events (SSE) for real-time streaming and caching for better response times.